**Too many hits, or none at all**

A query against a large document store can match hundreds of entries, and another query can fail outright. An application built on the Claude API should plan for both ends. Sending every match back can overflow the context, so the list should be cut to the most relevant entries. A failure calls for a suitable message describing what happened. These are the result-limit and error-handling practices for tool-based search (Method 1), in which a custom tool returns citable `search_result` blocks.